**My Claude Managed Agents session has stopped doing anything but hasn't ended. How do I work out what it wants from me?**

Check the `stop_reason` attached to the `idle` status, since it explains why the agent stopped working. In Claude Managed Agents, `idle` means that the agent has finished its current task and awaits input, which covers three situations. It may be waiting for a `user.message` to continue. It may be blocked until you send a `user.custom_tool_result` or a `user.tool_confirmation`. Or it may be paused because the session's budget cap was reached. The status looks the same in all three, so branch on the reason: `requires_action` marks a session that is waiting on you, and `budget_reached` marks one paused at its budget.